# Case study: a competitor briefing written by a team of Claude agents

A product group uses Claude Managed Agents (beta) to produce a briefing on rival bicycle brands. The work is split among subagents, draws on the web and has to meet a written standard.

**Splitting the work.** Coordination of agents, subagents and threads is switched on in the agent's configuration:

```
multiagent: {type: "multiagent_20261001", subagents: {...}, workflows: {type: "enabled"}}
```

The group also adds the system-prompt line that covers workflow runs. Their client is written to expect session threads and cross-posted tool confirmations, both of which come with multiagent sessions.

**Shaping web access.** The `web_search` and `web_fetch` tools take their settings from the toolset's `configs` entry. The group keeps both on through `enabled`, names trade publications in `allowed_domains` (the alternative control, `blocked_domains`, excludes sites), sets `user_location` so that search results are local to their market, and uses `max_content_tokens` to cap how much fetched content comes back. Their environment uses `limited` networking, which means its `allowed_hosts` applies to these two tools as well, so the publications are listed there too.

**Holding the result to a standard.** The client sends a `user.define_outcome` event to set up an *outcome*, a loop in which the agent iterates while a grader scores the work against a rubric. The `span.outcome_evaluation_*` events tell the client how the evaluation is going.

**A setting they left alone.** Inference location can be pinned for data residency with `model.inference_geo` on the agent, and a session can override it. The group has no such requirement. They note that the setting is subject to roster uniformity, so adopting it later would have to be considered across their agent roster.